OpenAI's GDPval, published in 2025 as "GDPval: Evaluating AI Model Performance on Real-World Economically Valuable Tasks," evaluates knowledge-work deliverables by grading them against a rubric for the task. When Anthropic ran it for its Claude Platform cost-and-intelligence guide, a Claude model served as the grader. Absolute scores from that run may consequently differ from GDPval results published elsewhere.